**The browser for my Claude agent is containerized, but a second tool runs on the host and I copied in my everyday browser profile. Good enough?**

Two things need fixing. With the browser use tool (`browser_toolset_20260801`), the browser and your executor code go in a dedicated container or virtual machine with minimal privileges and no access to sensitive filesystems or internal networks. Any tool you run alongside them needs that same isolation, so the one on the host has to move.

Replace the copied profile with a fresh one that holds no credentials. If the task can't be done without a logged-in session, create a dedicated low-privilege account for it and keep a human confirming account-changing actions.